**I created a fresh Claude Code self-hosted environment over the API. What's left before my end-to-end test script can run?**

Four steps remain on the CI host, using the `$ENVIRONMENT_ID` and `$ENVIRONMENT_SECRET` that the create call returned:

1. Export `E2E_REPLY_DIR` and install the capture Stop hook, which writes each turn's final reply to `$E2E_REPLY_DIR/<session_id>.txt` so the script can read it.
2. Start a runner with `SELF_HOSTED_RUNNER_ENVIRONMENT_SECRET=$ENVIRONMENT_SECRET` and `--lock-to-account <email>`, using the email address that `claude -p` is signed in with. The lock keeps other people's sessions away from this host's Claude sign-ins.
3. Export `CLAUDE_TEST_ENVIRONMENT_ID` with the value of `$ENVIRONMENT_ID`.
4. Run the test script, which creates a session, sends a follow-up and checks both replies.

Self-hosted environments are in public beta on Team and Enterprise plans.